Martin administers Claude Code for a company whose engineers also reach it through a platform that embeds it. He had set a model in managed settings, yet sessions inside that platform ran on something else, and he suspected his policy was broken.

The policy was working as designed. When a platform embeds Claude Code and sets `CLAUDE_CODE_PROVIDER_MANAGED_BY_HOST`, the host's model configuration takes precedence over managed model settings. The platform's choice therefore won over Martin's.

His control over which models are permitted is a separate matter. `availableModels` is the allowlist that administrators put in managed or policy settings to restrict the models users can select. A managed `availableModels` list remains in force on such a platform, with one exception: if the host supplies an allowlist of its own, Martin's list no longer stays in force there.